Find and Measure, steps two and three of `/claude-api preserved-thinking-migration` in Claude Code's `claude-api` skill, both work from a few of your own multi-turn sessions. Find captures them, diffs consecutive requests, and lists each place where your code edits the prefix, meaning the `system` prompt, `tools`, and messages ahead of a `thinking` block. Measure replays the same sessions with `"drop_block"` and reports which conversations lose `thinking` blocks, at which turn, and why. The replays are billed Messages API requests that you approve first.